A script or agent that runs an `mcpdo` command without naming a connection gets an error, since its stdin is not a TTY. The experimental Model Context Protocol (MCP) client does this so that a background job never acts on whichever server happened to be used last. On an interactive TTY, the same command goes to the most recently used connection. To permit that fallback outside a TTY anyway, set `MCP_ALLOW_DEFAULT_CONNECTION=1`.